Claude Haiku 5.5 is priced per MTok (million tokens) at a rate set by prompt length:

| Prompt size | Input / output per MTok |
|---|---|
| 100K tokens or fewer | $0.10 / $0.50 |
| Above 100K tokens | $0.50 / $2.50 |

The upper tier costs five times the lower one. The model also has a newer tokenizer, which counts the same text as about 30% more tokens, so a prompt's size needs to be judged in Claude Haiku 5.5 tokens when working out which row applies.